Hardcoded IP addresses can fall out of date, and the addresses used by Anthropic-hosted agentic browsers may change. A website owner writing rules to allow or disallow these browsers, which Claude products such as Claude Duet use on a user's behalf, is better served by automatic updates. Anthropic's recommendation is to refresh the rules automatically from the addresses listed under Claude-Agent at https://claude.com/.well-known/sail.